A publisher who wants a Model Context Protocol (MCP) server's name prefix to be based on a custom domain needs something other than a GitHub login, because GitHub authentication in the MCP Registry limits names to the `io.github.your-username/` prefix. The Registry, which has preview status, offers further authentication methods, and the method used has to match the namespace format of the name. The one that enables custom domains for server name prefixes is DNS authentication.